**What is left to the caller when a Claude request fails in Rust**

Retrying is already handled: the Claude API Rust SDK repeats failed requests without extra code from the developer. Deciding how to respond to a returned error remains the program's task, and that decision must not rest on the wording of the error message. Typed values carry the distinction:

```rust
use anthropic::{ApiErrorKind, CallError};

match client.messages().create(params).await {
    Ok(message) => println!("{}", message.text()),
    Err(CallError::Api(error)) if error.kind() == ApiErrorKind::RateLimit => eprintln!("{error}"),
    Err(error) => return Err(error.into()),
}
```

With `client` and `params` built earlier, this branches on the `CallError` variant and on `kind()`.